**Telling one failed request from another**

Sofia is on call for a travel booking company. Her alert says only "400 from job labelling", because the script that tags jobs in their self-hosted environment logs the HTTP status and discards the body. She cannot tell whether a developer sent bad labels or something else went wrong.

The status alone cannot separate the cases. Update Work Item, the beta Claude API endpoint `POST /v1/environments/{environment_id}/work/{work_id}` that edits a work item's metadata, has three specific error codes, and all of them use HTTP 400: `claude_code_key_creator_not_member`, `invalid_metadata` and `organization_on_hold`. The code is the value of `error.details.error_code` in the response body, so that is the field her script should log and branch on.

She also keeps a fallback branch, since this endpoint, like any method, can return the Claude API's general HTTP errors.